A trivia bot for a gaming community is written entirely with Python's `async` functions. Its author added Claude to generate questions, using an ordinary blocking client, and then wrapped each call in a worker thread so the bot would keep answering other players.

The Anthropic Python SDK for the Claude API provides two client classes. `anthropic.Anthropic()` is the synchronous client, and `anthropic.AsyncAnthropic()` is the async client, the one that matches code like the bot's:

```python
import anthropic

client = anthropic.Anthropic()             # synchronous
async_client = anthropic.AsyncAnthropic()  # async
```

Both come from the same `anthropic` package, installed with `pip install anthropic`. The trivia bot can construct the async client and drop its thread wrapper, while a plain sequential script, such as a one-off question importer, uses the synchronous one.